Advisor tool rate limits on the Claude API (the tool is in beta) come out of the same per-model bucket as direct calls to the advisor model. With `claude-opus-5-6` configured as the advisor, its consultations share a bucket with requests sent straight to `claude-opus-5-6`. If the advisor is rate-limited, the tool result shows `too_many_requests` and the request goes on. If the executor, the model handling the request, is rate-limited, the whole request fails with HTTP 429.